**I've always called `json.loads` straight on Claude's tool arguments because the API checks them first. Still safe with `eager_input_streaming` on?**

No. That validation belongs to standard buffered streaming, where the Claude API buffers and validates each parameter value. Fine-grained tool streaming, enabled by `eager_input_streaming: true` on a user-defined tool, skips it, so the string you accumulate from `partial_json` fragments carries no guarantee of being valid JSON. Wrap the parse. In Python, catch `json.JSONDecodeError`, where `raw_input` is the accumulated string:

```python
try:
    parsed = json.loads(raw_input)
except json.JSONDecodeError:
    print(f"Invalid tool input: {raw_input}")
else:
    print(f"Tool input: {parsed}")
```

If the parse fails, the tool can't run on that input.